**Root-cause analysis across TestDino run history**

A snapshot of one run is sometimes less than a user wants for a failing automated test. The user may instead ask for a root-cause analysis and recommendations that draw on historical runs. In the TestDino plugin in anthropics/claude-plugins-community, the `testdino-runs` skill directs Claude to a particular tool for that request: `debug_testcase`. A question about one specific run goes to `get_run_details` instead.